**Zoom AI Services API: OpenAPI document and base URL**

The AI Services reference in the Zoom plugin, a partner-built Claude plugin in Anthropic's knowledge-work-plugins repository, records two addresses for the Zoom AI Services API. One is the canonical OpenAPI JSON, the official Zoom API Hub document that the reference mirrors. The other is the base URL of the API.

```
OpenAPI JSON: https://developers.zoom.us/api-hub/ai-services/methods/endpoints.json
Base URL:     https://api.zoom.us/v2
```